During a handover, a new on-call engineer finds that her team's Claude setup includes the Dynatrace MCP Server plugin. She wants to know what she could look up with it when a service misbehaves at night: open incidents, security weaknesses, errors, cluster activity.

The plugin's tool list includes six lookup tools:

```
get_environment_info
list_problems
list_vulnerabilities
list_exceptions
find_entity_by_name
get_kubernetes_events
```

Going by the names, three of them list problems, vulnerabilities and exceptions. One returns information about the environment, one locates an entity from its name, and one retrieves Kubernetes events.

She should also raise a point with her team. The Dynatrace MCP Server is marked deprecated in the Claude marketplace and is no longer maintained, with Dynatrace-for-AI + dtctl named as the migration path for local development.